**How to rotate a GitHub token on a running Managed Agents session (Python)**

Claude Managed Agents lets you replace the GitHub token of a mounted repository without ending the session. A mounted repository is a session resource of type `github_repository`, and its `authorization_token` is the credential used to clone it and push to it. GitHub access is in beta and needs the beta header `managed-agents-2026-04-01`.

1. Find the resource ID. Each resource has an `id` such as `sesrsc_01ABC...`. If you saved it from the session creation response, use that. Otherwise list the resources, which corresponds to `GET /v1/sessions/{session_id}/resources`.
2. Call `update` with the resource ID, the session ID and the new token.

```python
listed = client.beta.sessions.resources.list(session.id)
repo_resource_id = listed.data[0].id
print(repo_resource_id)  # "sesrsc_01ABC..."

client.beta.sessions.resources.update(
    repo_resource_id,
    session_id=session.id,
    authorization_token="ghp_your_new_github_token",
)
```

The resource ID is the first, positional argument, while `session_id` and `authorization_token` are keywords. The snippet takes the first listed resource, which suits a session that mounts a single repository.

Outside Python, the listing step is spelled according to the SDK or tool:

| SDK or tool | Listing call |
| --- | --- |
| Python, TypeScript, Ruby | `client.beta.sessions.resources.list()` |
| Go, C# | `client.Beta.Sessions.Resources.List()` |
| Java, Rust | `client.beta().sessions().resources().list()` |
| PHP | `$client->beta->sessions->resources->list()` |
| CLI | `ant beta:sessions:resources list` |

Go and C# developers read the identifier from a field named `ID`.